**Q: I was under the impression a Claude batch meant one template run over many rows. Can unrelated prompts share a batch?**

They can. In the Message Batches API, every `Request` carries its own Messages API parameters, such as `model`, `max_tokens` and `messages`, inside `params`. This Python call sends two different topics together:

```python
from anthropic.types.message_create_params import MessageCreateParamsNonStreaming
from anthropic.types.messages.batch_create_params import Request

prompts = ["Summarize climate change impacts", "Explain quantum computing basics"]

message_batch = client.messages.batches.create(
    requests=[
        Request(
            custom_id=f"request-{i}",
            params=MessageCreateParamsNonStreaming(
                model="claude-opus-5-6",
                max_tokens=16000,
                messages=[{"role": "user", "content": prompt}]
            )
        )
        for i, prompt in enumerate(prompts, start=1)
    ]
)
```

The climate summary and the quantum computing explanation go out in one `client.messages.batches.create` call, each with a complete `params` value of its own.